**Always allow for private-address sites in Code sessions**

**Always allow** appears on the built-in browser's question in a Code session on the device, in Claude Desktop on third-party (3P) 20.12914.0 or later. It's for sites such as `staging.example.com` that have a public-looking name but lead only to private addresses. After the user confirms in a second window, Claude reads, clicks, and types there in Code sessions without asking, and in **Auto mode** runs scripts too.

Where `mcpPersistentAlwaysAllowEnabled` or `autoModeEnabled` is `false`, the choice isn't offered and an earlier choice doesn't count. Organizations managed from the Enterprise Admin Console might not have it.